A general counsel reviewing a draft AI policy notices two kinds of unfinished business: tags in the middle of sentences, and a short list of questions closing each section. She asks whether the list just repeats the tags. In drafts from the policy-starter skill, which belongs to the ai-governance-legal plugin in Anthropic's claude-for-legal repository, the two are distinct. The inline `[review]` flags are the "fill in the specifics" items, such as a named tool or a threshold. The open questions at the bottom of each section are the "we don't have a position here yet" items. The skill calls for 2-3 of them per section, and they are decisions the attorney needs to make before that section is ready.